Omitting `checkout` from a `github_repository` resource gives a Claude Managed Agents (beta) session the repository's default branch. Including it selects something else, in one of two forms. The TypeScript alternatives:

```ts
checkout: { type: 'branch', name: 'develop' }
```

```ts
checkout: { type: 'commit', sha: commitSha }
```

The branch form takes a `name`, while the commit form takes a `sha`.